**Keeping only administrator-chosen hooks in Claude Code**

Because a plugin's hooks are shell commands that fire around events like tool calls, an organization may want only hooks that its administrator picked. Claude Code supports narrowing the set to hooks defined in the organization's enforced settings plus hooks shipped by force-enabled plugins, meaning plugins the administrator turned on for the organization. Hooks from other origins fall outside that set. An administrator applies this restriction in managed settings.